Comparing two system prompts side by side, reverting a new tool that made results worse, and refining an agent while its sessions keep running all require one long-lived agent whose changes are tracked. Code that calls `agents.create()` anew for each run can do none of these things. Claude Managed Agents (beta) supports them through versioning, which is why it models agents as objects separate from sessions.